An event coordinator who codes on the side has her lookup function returning a Python dictionary of conditions. She pastes it into an ordinary chat message ("the weather was rainy") and wonders how Claude is supposed to know which request it answers.

The Claude API has a dedicated content block for this, `tool_result`. The Claude Cookbook notebook "Extended thinking with tool use" builds it like this with the Anthropic Python SDK and Claude Sonnet 5.5 (`claude-sonnet-5-5`):

```python
import json

result_block = {
    "type": "tool_result",
    "tool_use_id": tool_use_block.id,
    "content": json.dumps(tool_result),
}
```

In this code, `tool_use_block` is the `tool_use` block in which Claude asked for the tool, and `tool_result` is the dictionary her function returned. The `tool_use_id` field carries the `id` of that `tool_use` block, which links the answer to the request. The notebook turns the dictionary into a JSON string with `json.dumps` before placing it in `content`.